**Where should the deploy gate live in an async tools agent?**

*Claude Messages API, async tools. Claude reads the check result and decides whether to deploy. Good enough?*

No. Async tools let your application mark a slow call `status: "running"` and send its result later, and in that setup your own code is the main safeguard for risky steps such as a deploy, refund or payment. If the step needs an approval or a check first, enforce that requirement in the code that carries out the step. Don't rely on Claude's reading of a tool result to hold it back, since fake text can look like the result of a running call. Have the function behind your deploy tool refuse until your records show that the check passed.